No low-confidence dollar figure goes into a payment run before the business owner confirms it, and each one is surfaced with its vendor and invoice number. A field earns the low tag through glare, cropping, handwriting or a total that fails to add up. Values read from an image that remain internally consistent are rated medium, while machine-readable text and numbers that foot against the line items are rated high. This three-level tagging, applied to every extracted field, is how the ap-processor skill in Anthropic's Small Business plugin grades bill data.